**Where does Claude's text editor tool execute? I figured Anthropic runs it on their servers and I upload my repo first.**

It executes on your side. The text editor tool (`str_replace_based_edit_tool`) is a client-side tool that runs in your environment. Anthropic supplies the schema, and your application supplies the file access. When Claude wants to read or change a file, the Messages API response contains a `tool_use` content block that describes the request:

```json
{
  "type": "tool_use",
  "id": "toolu_01A09q90qw90lq917835lq9",
  "name": "str_replace_based_edit_tool",
  "input": {
    "command": "view",
    "path": "primes.py"
  }
}
```

Nothing has been read at that point. Your code opens `primes.py`, or makes the edit if the command is an edit, and sends the result back to Claude so the conversation can continue.